Before a generated proposal goes out, a sales-operations analyst named Tom copies the whole agent transcript into a second chat and asks whether the chosen customer stories and the pricing make sense. He would like that check to happen during the run.

In Claude Managed Agents (beta), a coordinator agent with `{"type": "advisor", "model": ...}` in its `multiagent` roster can do this itself. When the coordinator calls its advisor tool, the platform shows the advisor model the conversation so far, and the guidance comes back into the coordinator's turn. The advisor has no tools of its own.

The Claude Cookbook's sales-proposal example (May 3, 2026, defaulting to `claude-opus-5` for coordinator and advisor) used it to sanity-check the case-study picks and pricing framing before writing. Its coordinator's system prompt included this step:

```
4. Before writing, consult your advisor to check the case-study picks and the pricing framing against the prospect's priorities.
```